Most days Ingrid has a web project running on port 3000. She is about to start a dice-rolling tool server for Claude on the same laptop and wants a clear message if the two collide.

The MCP server in Anthropic's quickstart "Build your first MCP server for Claude" handles this. It is one JavaScript file, `server.mjs`, built on the MCP TypeScript SDK's Express app. It listens on `127.0.0.1` at the port in the `PORT` environment variable, or 3000 when that is unset:

```js
const PORT = Number(process.env.PORT ?? 3000);
app.listen(PORT, '127.0.0.1', (err) => {
  if (err) { console.error(`failed to listen on ${PORT}: ${err.message}`); process.exit(1); }
  console.log(`quickstart-server listening on http://localhost:${PORT}/mcp`);
});
```

Express 5 doesn't throw when a port is taken. It passes the problem to the `listen` callback as `err`, so the callback checks it, prints the reason and exits. On a successful start with the default port, the printed address is `http://localhost:3000/mcp`.